**Q: I gave one of Claude's answers in Slack a thumbs-down and now it has gone silent in that thread. Did I break something?**

Nothing is broken, provided you used the button. In Claude Tag, some of Claude's replies come with thumbs-up and thumbs-down buttons for rating the reply. When anyone selects the thumbs-down button, Claude mutes that thread, which means it stops posting there. It also leaves a notice in the thread that begins with `:mute: Claude is muted in this thread`, so check for that message.

The button and the emoji behave differently. Adding a 👎 emoji reaction to one of Claude's replies does not mute the thread. Only the rating button does.